**Do subagents have to be passed when creating a session?**

A reviewer and a test writer that work under an engineering lead never appear in the session request. In Claude Managed Agents (beta), they are recorded in the lead agent's definition, under `subagents.predefined_agents`, and the lead calls on them when the work requires it. Inline agents, defined by the lead at delegation time and not saved, are a further option as long as they remain enabled. The request only has to reference the lead and an environment, which in Python is `client.beta.sessions.create(agent=lead_agent.id, environment_id=environment.id)`.